Customers of an interior-design service are shown "your agent worked for N seconds", and one of them points out that N exceeds the time she spent waiting. The service runs on Claude Managed Agents, and its developer read the number from `stats.active_seconds`.

A session object has two fields named `active_seconds`, and they measure different things. `stats.active_seconds`, in the timing-statistics object, sums per-thread time. `usage.active_seconds` is the time during which at least one thread was running, with overlap between concurrent threads counted once.

Suppose two threads run side by side over the same 60 seconds. The `stats` figure adds both and reaches 120, while the `usage` figure is 60. For the customer-facing line, `usage.active_seconds` is the match, because it counts each busy second once. `stats.active_seconds` answers another question: how much running time all threads added up to.